**Matching the session name to the JWT when joining**

The session name that a web Zoom Video SDK app joins has to be the same as the `tpc` value inside the Video SDK JWT that its server issued. That token is passed as the signature, together with a display name for the participant and, optionally, a session password. The Session Join Pattern in the partner-built Zoom plugin for Claude hands these values, in the order topic, signature, user name, password, to `client.join()`.

```javascript
await client.join(topic, signature, userName, password);
```